`response.usage.output_tokens_details` is the object that holds `thinking_tokens`, the number of tokens Claude spent thinking, on a Messages API response in the Anthropic Python SDK. The output token count is read separately from `response.usage.output_tokens`. Anthropic's program for comparing effort levels checks that the details object is present before reading from it and uses 0 otherwise.

```python
details = response.usage.output_tokens_details
thinking = details.thinking_tokens if details else 0
output = response.usage.output_tokens
```